**Q: Am I right that a Zoom recording bot on Linux saves the video and audio as separate files and only combines them afterward?**

Yes, that is the architecture in the Meeting SDK Linux guide of the Zoom plugin in Anthropic's knowledge-work-plugins repository. The recording bot's goal is to record meetings with synchronized audio and video. It joins the meeting, calls StartRawRecording, and subscribes to both audio and video. The two streams are written separately: YUV420 video goes to `video.yuv` and PCM audio goes to `audio.pcm`. FFmpeg then merges the two files into `output.mp4`, as in the guide's post-processing call:

```cpp
system("ffmpeg -video_size 1280x720 -pixel_format yuv420p -f rawvideo -i video.yuv "
       "-f s16le -ar 32000 -ac 1 -i audio.pcm "
       "-c:v libx264 -c:a aac -shortest output.mp4");
```